A screenplay-feedback tool passes its history through home-made middleware that tidies, merges and tags messages. Since thinking was turned on, some requests fail with status 400.

Thinking blocks, which carry Claude's reasoning and a signature, have strict handling rules. The Claude API returns a 400 error in these cases:

- A run of thinking blocks is edited, reordered, or partly dropped.
- A thinking block appears in a `user` message.
- A thinking block carries `cache_control`.
- The request ends with a thinking block.

Each case points to a middleware step to check. Tidying must not rewrite or sort the blocks, merging must not fold Claude's reasoning into the writer's message, and tagging must skip thinking blocks when adding `cache_control`. The safe pattern adds the response's `content` to `messages` as one unchanged assistant message and never leaves a thinking block last in the request.